**New to Claude Code here. It runs shell commands and hook scripts for me. Can I keep my API and cloud keys out of the environment those processes get?**

You can, with an environment variable that arrived in Claude Code 2.1.83 (March 25, 2026):

```
CLAUDE_CODE_SUBPROCESS_ENV_SCRUB=1
```

Setting it to `1` strips Anthropic credentials and cloud provider credentials from subprocess environments, meaning the environments of processes that Claude Code launches. The release named three kinds of subprocess: the Bash tool, hooks, and MCP stdio servers. A hook script or shell command that relies on cloud provider credentials from its environment will not find them there once the scrub is on.